Kofi, a project manager, has a routine that makes Claude produce status reports in the company format. So many people have asked for it that he wants it to become the standard for everyone.

On Team and Enterprise plans, he can publish this skill, a workflow he created for Claude, to his organization's library. He goes to Customize > Skills, opens the skill, and clicks "Publish to org." His organization requires review, so he also chooses how he'd like it offered: Available to install, Installed by default, or Required. He can add release notes for the reviewer before submitting.

Kofi picks Installed by default, but that choice is a proposal. An owner, or someone with permission to review requests, sees it preselected and can change it. The reviewer also decides who gets the skill: everyone or specific groups.